**I assumed having several Google accounts connected to Claude only works in the browser. Is that right? I mostly use my phone.**

No, it isn't limited to the browser. Multiple connected Gmail, Google Calendar, and Google Drive accounts work on claude.ai, in the Claude desktop app, and in the Claude apps for iOS and Android, so an iPhone or an Android phone is covered. The condition to check is your plan: multiple accounts are in beta on Free, Pro, and Max. To add one, open Gmail, Google Calendar, or Google Drive in Customize and choose **Add another account**.